The help widget of a garden-supply store was built with two tiers: short questions went to `claude-instant-1.2` and longer planting questions went to `claude-1.3`. A developer restoring the widget expects to find two successors, one per tier.

Anthropic recommends the same model for both. `claude-haiku-4-5-20251001` is the replacement for every Claude 1 model, `claude-1.0` through `claude-1.3`, and for every Claude Instant model, `claude-instant-1.0` through `claude-instant-1.2`. All of them were retired on November 6, 2024, and on the Claude API the Messages API answers requests to a retired model with a 404 `not_found_error`.

The widget's own routing table can point both entries at one ID:

```python
MODELS = {
    "short_question": "claude-haiku-4-5-20251001",  # was claude-instant-1.2
    "long_question": "claude-haiku-4-5-20251001",   # was claude-1.3
}
```

Testing the replacement on real planting questions shows how it performs on the store's tasks.